**Claude drafted a Markdown document in the chat. Is that a generated file?**

*I've been searching `generated_files` in the Compliance API response for a requirements draft and can't find it.*

Try `artifacts` instead. On messages returned by Get chat messages for Claude Enterprise chats, that array holds versioned documents, such as code or Markdown, that the assistant generated or updated in its response. It typically appears on assistant messages. Each entry has four fields: `id`, `version_id`, `title` and `artifact_type`.

```json
{
  "id": "claude_artifact_01HqRsTuVwXyZa2BcDeFgH4J",
  "version_id": "claude_artifact_version_01KmNpQrSt3UvWxYz5AbCdEfG",
  "title": "Dashboard Requirements Draft",
  "artifact_type": "text/markdown"
}
```

Two exceptions exist. Code artifacts with the `cart_` ID prefix are not listed in `artifacts`, and a report from Claude's Research feature can be missing there, with its text in the message's `content`.